Three students share a repository for a flashcard app that asks Claude to write quiz questions. One of them pasted his API key into a Java constant, and the other two edit that line to their own keys every time they run the project on their laptops.

The Anthropic Java SDK has a default way to create a client that keeps the key out of the code. `AnthropicOkHttpClient.fromEnv()` resolves credentials from the environment, and it is the preferred approach for local development over hardcoding a key.

```java
import com.anthropic.client.AnthropicClient;
import com.anthropic.client.okhttp.AnthropicOkHttpClient;

AnthropicClient client = AnthropicOkHttpClient.fromEnv();
```

`AnthropicClient` is the type of the variable, and `AnthropicOkHttpClient` produces the client. Each student supplies credentials on their own machine, for example through `ANTHROPIC_API_KEY`, and the shared Java file stays identical for everyone.